**Decision guide: provisioning Claude users from Google Workspace**

Claude accepts Google Workspace as its identity provider for single sign-on (SSO) and automated user provisioning. Which provisioning method you can use depends on the kind of organization.

| Organization | Google Workspace SSO | SCIM auto-provisioning |
|---|---|---|
| Team plan | Yes | No; JIT provisioning can be used instead |
| Enterprise plan | Yes | Yes |
| Console organization | Yes, with a parent organization | Only if the organization is eligible |

SCIM is the Google directory sync that adds people to Claude automatically. JIT (just-in-time) provisioning is the alternative open to Team plans, whose admins skip the SCIM step altogether.

**If you choose SCIM, check aliases first.** SAML, which handles sign-in, and SCIM must both use `primaryEmail`. For anyone who has aliases, make sure the primary Google email matches the address that SCIM sends.

**If an email domain change is coming, your provisioning method decides the plan.**

- *Without directory sync:* Verify the new domain in Claude, leave the old domain verified, and use a custom user attribute so that Google goes on sending Claude each person's current address. This keeps people on their existing Claude accounts.
- *With directory sync (SCIM):* The custom attribute method does not work, because SCIM always sends the primary email. Leave the old domain as the primary email for Claude users and add the new domain as an alias.

An Enterprise organization that syncs its directory and is moving from `old.example` to `new.example` would therefore keep `ana@old.example` as Ana's primary address and give her `ana@new.example` as an alias.